**Q: I set up a pile of plugins from `claude-code-plugins` a while back and now I hear it's deprecated. Am I in for an afternoon of uninstalling and reinstalling?**

Probably not. The `claude-code-plugins` marketplace in `anthropics/claude-code` is deprecated, but you can leave both the marketplace and the Claude Code plugins you installed from it as they are. They update from the `claude-plugins-official` repository.

Two plugins are exceptions. `ralph-wiggum` is now `ralph-loop`, which you install from `claude-plugins-official` if its `/ralph-loop:` commands aren't available. `claude-opus-4-5-migration` is retired and should be uninstalled. For anything new, run `claude plugin install <plugin>@claude-plugins-official` in your shell.